Finishing one matching response doesn't settle a leak that touches several things. If both the **Beta token** and a host could be exposed, for example, an Owner rotates the token and contacts the Anthropic account team, also revokes the active Tunnels API keys, and the compromise procedure follows. Any further exposure brings in the "anything else" case as well. This follow-each-case rule governs Claude Enterprise research preview MCP tunnels that show a Beta token or the banner "Use connect tokens for this tunnel."